**`effort` within a session's `model` override**

`effort` takes effect for a single Claude Managed Agents session when it is written inside the `model` object that overrides the agent's model at session creation:

```json
{"id": "claude-opus-5-6", "effort": "high"}
```

Because the override replaces the agent's `model` object completely, this is where such a session gets a specific level. The level has to be one that the named model supports; an unsupported level makes the request return a 400 error.